**Progress updates between tool calls on Claude Opus 5.5**

Progress updates are the text an agent writes between tool calls, and in Claude Managed Agents (beta) the longer ones might not reach your client on some models, such as Claude Opus 5.5. In place of an `agent.message` event, the client gets an `agent.thinking` event, which has no text. When your application displays these updates to users, prompt the agent to keep each update to a short sentence.